A web developer using Claude Code in VS Code declines the trust prompt by mistake and wants it back without reloading the window. Claude Code 2.1.329 added a line above the message box after the prompt is declined, with Review trust, which brings the prompt back with no reload.

Two other VS Code changes arrived in 2.1.329. Pressing Down in a permission prompt now stops at the last item instead of wrapping around to Yes.

Command output was also changed to show hidden characters, and control sequences other than plain colors, as symbols. If this developer prints localized strings, the effect may be visible: Persian, Khmer, Lao, Sinhala and Malayalam text can look broken or out of order in command output.